**Q: I run my calendar in GoHighLevel and saw an appointment plugin for Claude. What does it actually do?**

Appointment Booking for GoHighLevel is a MakeBox plugin listed in the Claude marketplace. According to its listing, it shows you your GoHighLevel week, finds free times, and books, moves or cancels appointments after you approve. It also handles three related calendar jobs: confirming tomorrow's visits, listing no-shows (customers who missed their appointment), and blocking time off in your calendars. The approval condition matters, because a booking, a move or a cancellation goes ahead once you have agreed to it. The plugin's marketplace page offers an "Add to Claude" link.